**Making `read_page` the mandatory first step**

An agent design might call for Claude to read the page structure before doing anything else, and naming that member as the required tool looks like a way to guarantee it. The Claude API refuses such a request with `invalid_request_error`. Naming the toolset as a whole, `browser`, fails in the same way. Neither the browser use toolset (`browser_toolset_20260801`) nor any of its members can be the target of a `tool_choice` whose type is `tool`.